**Mounted drive prompt: paths under `/media` and `/run/media`**

The mounted drive prompt in Claude Code guards mounted drive paths on macOS, Linux and WSL against a recursive `rm` or a `/*` removal. Under `/media` and `/run/media` it covers the shapes below, where every placeholder is exactly one path segment.

| Under | Shapes | Example |
| :- | :- | :- |
| `/media` | `/media/<user>`, `/media/<user>/<drive>`, `/media/<user>/<drive>/<name>` | `/media/alex` |
| `/run/media` | `/run/media`, `/run/media/<user>`, `/run/media/<user>/<drive>`, `/run/media/<user>/<drive>/<name>` | `/run/media/alex/USB/build` |

An `rm` on `/media` itself shows the reason `Dangerous rm operation on critical path: <path>` instead.